**Rate limits seem like a short list, so I've been treating the report as one response. Safe assumption?**

Don't rely on it. In the Claude Platform Admin API, both rate-limit lists support pagination: `rate_limits` for the organization (`GET /v1/organizations/rate_limits`) and `workspaces.rate_limits` for a single workspace (`GET /v1/organizations/workspaces/{id}/rate_limits`). Page through them the way you would members or invites. In the Python SDK, iterating over the result fetches more pages automatically:

```python
for entry in client.beta.organization.rate_limits.list():
    print(entry)

for entry in client.beta.organization.workspaces.rate_limits.list("wrkspc_..."):
    print(entry)
```

Over raw HTTP you receive one page per request and follow cursor pagination for the rest. Code that reads only the first response can miss entries whenever the list spans more than one page.